While writing a deployment template for a Rust data pipeline, Hana lists five identity-related variables and wonders which ones every team must fill in. Some teams have no service account or workspace value to give her, and she has been inventing placeholder text for them.

The placeholders are unnecessary. For a workload identity that the Anthropic Rust SDK reads from the environment, `ANTHROPIC_SERVICE_ACCOUNT_ID` and `ANTHROPIC_WORKSPACE_ID` are optional. They are sent if set, so a team without a real value should leave them unset.

The required variables are `ANTHROPIC_FEDERATION_RULE_ID`, `ANTHROPIC_ORGANIZATION_ID`, and one of `ANTHROPIC_IDENTITY_TOKEN_FILE` or `ANTHROPIC_IDENTITY_TOKEN`. The builder's `build` method considers the workload identity as the second step of its credential search, after the profile named by `ANTHROPIC_PROFILE`, and only when neither `ANTHROPIC_API_KEY` nor `ANTHROPIC_AUTH_TOKEN` is set. Hana marks the two extra variables as optional in her template.